**Can the company CA sign for an MCP tunnel deployment?**

Keep it out of the deployment. A CA key placed in a Claude Enterprise MCP tunnel install is readable by everyone with read access to the Docker Compose `data/` directory or, on Kubernetes, the namespace's Secrets. Instead, use OpenSSL in a new, empty directory to make a CA that serves only this tunnel. It has an EC `secp384r1` key, `-sha384`, and `-days 1825`, with the extensions `basicConstraints=critical,CA:TRUE,pathlen:0` and `keyUsage=critical,keyCertSign,cRLSign`. You and an Owner then add it to the tunnel. This procedure belongs to the option called "Your own CA".